The ecological fallacy is one of the cautions listed in the statistical-analysis skill of Anthropic's data plugin, which lives in the GitHub repository anthropics/knowledge-work-plugins. It is the error of assuming that a trend seen in aggregate data also holds for the individuals inside the aggregates. The skill illustrates it with a pair of statements: "Countries with higher X have higher Y" does not mean "individuals with higher X have higher Y". The topic appears among the skill's guidance on when to be cautious about statistical claims.